**Q: All our subsidiaries were formed in Delaware, so I figured one filing calendar covers the lot. Does the entity-compliance skill group them that way?**

It does not. According to the entity-compliance skill in Anthropic's corporate-legal plugin, a filing calendar depends on entity type, not just jurisdiction. The skill calls treating a "Delaware entity" as a single bucket "a common and consequential error", because Delaware corporations, LLCs and LPs have different filings, different deadlines and different consequences for a miss. It gives Claude two instructions on this point: confirm the entity type from the entity table before computing or reporting a deadline, and never copy a deadline from one entity type to another in the same state.